Micah Stairs, Firecrawl's Head of Support Engineering, asked Claude through Claude Tag, Anthropic's agent for team channels, for a way to look up teams by their slug in his team's admin panel. A slug is a short text identifier. Developer Support Engineer Gaurav Chadha tested the pull request and found that generated default slugs needed to work too, and Claude updated the same pull request. The change merged about three hours after the first request, all in one Slack conversation.